Back from lunch, Rafael has three terminals open and can't recall which one will stop and ask before touching files. He considers requesting a harmless edit in each to see what happens.

No test is needed, because the Claude Code CLI shows the active permission mode, the setting for what Claude may do without asking, in its status bar. The labels are:

| Status bar | Mode |
| :- | :- |
| `⏸ manual mode on` (gray) | `default` |
| `⏵⏵ accept edits on` | `acceptEdits` |
| `⏸ plan mode on` | `plan` |
| `⏵⏵ auto mode on` | `auto` |
| `⏵⏵ don't ask on` | `dontAsk` |
| `⏵⏵ bypass permissions on` | `bypassPermissions` |

The terminal with the gray `⏸ manual mode on` is the one that asks before most edits, shell commands, and network actions. Rafael can press `Shift+Tab` in another session and watch the label change as the modes cycle.